Within 48 hours of release was the typical time one education company took to put new Claude features into its learning platform. Anthropic's customer case study presents that pace of adopting Claude releases as something that helped the company stay competitive in AI-powered education. The company in question is StudyFetch, which built its platform on Claude from the start.